Two things can go wrong quietly when an MCP (Model Context Protocol) client talks to Claude. Tool requests may keep coming so that a query never settles, and a reply may be truncated or refused yet look finished. The first is handled by limiting the rounds of tool calls per query; the Python MCP tutorial client uses a constant that can be raised or lowered:

```python
MAX_TOOL_TURNS = 10
```

The second is handled by reading the field that reports why Claude stopped, `stop_reason`.